The Invezgo connector for Claude accepts questions in two languages, plain English or Bahasa Indonesia, according to its Claude marketplace listing. The listing says the answers are backed by real market data and that coverage extends to every stock (saham) and index listed on the Indonesia Stock Exchange (IDX). Two indices are named specifically among those covered: IHSG/JCI and LQ45.